A single query for Claude Platform usage or cost figures cannot cover an arbitrary period, because date ranges and time buckets both have limits. Within those limits, a request takes dimensions and filters to shape the data, and it carries a beta header. Anyone reading recent numbers should also check the documented data freshness. These rules belong to the usage and cost endpoints of the Usage and Cost Analytics API, described at `https://platform.claude.com/docs/en/manage-claude/usage-cost-analytics-api.md`.